Testing is part of adopting Anthropic's "Payments, account numbers, and financial records" block, the system prompt text for Claude agents that covers full account numbers, claims about checks, report figures, payments, and messages. The block's effects are not confined to risky moments: it can change how Claude handles ordinary work. Anthropic therefore advises trying it on your own tasks. An agent that drafts emails or updates workbooks, for example, should be run on those everyday jobs with the block in place so that any differences can be seen.